**One of the agents in my Claude Code workflow seems stuck. I figured my only option was to cancel the entire run. Is that right?**

No, you can act on a single agent. Open the dynamic workflow's progress view with `/workflows` and select the agent. Pressing `r` restarts the selected running agent, and pressing `x` stops it.

Check your focus before using `x`: it stops the selected agent, but when focus is on the run, it stops the whole workflow. If you only want a break, `p` pauses the run, and the same key resumes it. The view has one more action key, `s`, which saves the run's script as a command. A dynamic workflow is a script that orchestrates many subagents, so saving it lets you run that orchestration again.